The plugin for Claude Code that comes with Claude for commerce builds an agent against your own systems and reads the cloned repository as its reference while doing so. It holds four commands and six skills. The commands are `/scaffold-commerce-agent`, `/add-commerce-flow`, `/author-commerce-evals`, and `/review-commerce-agent`, and the skills load when a Claude Code conversation matches them. Claude for commerce is an open-source blueprint for shopping and merchant agents on Claude, and its repository README has the installation instructions.